# Questions and answers on genes, RNA data and clusters in PeakVI work

These answers concern `atac_peakvi.md`, the reference on scATAC-seq analysis with PeakVI in the scvi-tools skill of Anthropic's bio-research plugin. PeakVI is a deep generative model of binary peak accessibility that provides a latent representation for clustering.

**Can peak data be summarized by gene?**
Yes, through gene activity scores, provided that peak-gene annotations are available. The function `compute_gene_activity(adata, peak_gene_map)` takes the ATAC data and a dict mapping peaks to genes. A cell's score for a gene is the summed accessibility of all peaks mapped to that gene, where `peak_idx` holds those peaks' column positions:

```python
gene_matrix[:, i] = np.array(adata.X[:, peak_idx].sum(axis=1)).flatten()
```

**What does that function return?**
It builds a new AnnData, with cells as rows and genes as columns, stored as a sparse `csr_matrix`. The original `obs` is copied into it.

**What if RNA was measured too?**
Two routes are named for multiome data or for separate RNA and ATAC from the same cells. One is MultiVI, for joint RNA+ATAC analysis, and the other is the WNN (weighted nearest neighbors) approach. The reference adds that a shared latent space allows labels to be transferred from RNA to ATAC.

**Why is the clustering poor?**
According to the reference's troubleshooting table, the cause is too few informative peaks, and the solution is to use variable peaks, which are those with high variance.

**Why does batch dominate the result?**
The same table blames strong technical effects and says to ensure that `batch_key` is set. That argument names the batch annotation column and is passed at setup:

```python
scvi.model.PEAKVI.setup_anndata(adata, batch_key=batch_key)
```